A platform engineer tries to change the mode Claude works in during a coding session and finds that the automatic option is closed to him. His administrator wants to know where that is controlled and whether it covers the desktop app too.

The Claude for Government setting is **Auto mode**, which controls whether members can switch to the mode of the same name. It applies to both Claude Code and Claude Desktop, and its default is **Blocked**. A tenant administrator or organization owner finds it on the admin portal's **Config** page under **Integrations**. One condition matters: the setting takes effect only once the agency has the **Claude Code** section on the Config page. While Claude Code is in early access, that section appears once the agency has access. Skipping permission prompts is handled by a different setting, **Bypass-permissions mode**.